**Weird one: I opened a second terminal for regular work, ran `ant profile list`, and the asterisk is on `admin`. I only logged in as admin in the other window. Why?**

That's expected. Running `ant auth login --profile admin --admin` for the Claude Admin API makes `admin` the active profile of the `ant` CLI, and your other shells use it too. Until you switch back, any client in those shells that relies on the active profile, the `ant` CLI included, can run as an admin.

The window where you exported `ANTHROPIC_AUTH_TOKEN` behaves differently. There, with `ANTHROPIC_API_KEY` unset, the SDK and the CLI send the exported token on every call, whichever profile is active. Changing the active profile therefore doesn't stop that shell from using the admin token.